# Worked example: an AWS request in Claude Tag, from direct message to channel

An engineer knows that her organization connected an AWS role through Claude Tag's **Federated agent access**. She opens a direct message with `@Claude` and asks it to query AWS. Claude quotes HTTP 403 and a reason starting with:

```
request blocked: federated connections work only in agent sessions
```

The alternative wording, `request blocked: this credential only works in channel sessions, not personal ones`, would have meant the same. A direct message is a personal session: it runs under her own account, so the token has no agent identity to name. Federated connections function only in agent sessions, such as a Slack channel, in which Claude acts under the organization's agent identity. Her admin can't change this, because no setting turns the connections on for personal sessions.

She moves to a channel where the connection applies and asks again. This time Claude quotes HTTP 502 with a reason that begins "injection failed", which usually means the other party refused the token exchange. Here that party is AWS; for other connections it would be Google Cloud or the organization's authorization server.

She also looks for the connection's name in the quoted line. Reasons with 403 or 502 can carry it in parentheses, in the form `("gateway.example.com")`, though not in cases such as a channel with channel-only access. The two 503 reasons never carry it.

After the admin corrects the role, the exchange succeeds. Any status she sees from the AWS API now is AWS's own, since responses from a cloud API or a gateway are passed to Claude as is.